**Two settings questions from a beginner: how do I get Claude Code to answer in Japanese, and can each project control how the @ file picker treats gitignore?**

Each has its own setting, and both arrived in Claude Code 2.1.0 on January 7, 2026. The `language` setting configures Claude's response language. The example given for Japanese was:

```
language: "japanese"
```

For the picker that you use when @-mentioning a file, the release added `respectGitignore` support in `settings.json`, which gave per-project control over @-mention file picker behavior. Use `language` for the replies and `respectGitignore` for the picker, and run `claude --version` to make sure you have 2.1.0 or later.